**Code review: a workspace default that does not carry over to Google Cloud**

*Change under review:* a service that calls Claude Sonnet 5.5 is being ported from the first-party Claude API to Claude Models on Google Cloud (Anthropic managed). The author removed this field from every `POST /v1/messages` body and wrote that the workspace default would take over:

```json
"inference_geo": "us"
```

**Comment 1: restore the field.** `inference_geo` is the data residency parameter that decides where model inference runs. The Messages API generally accepts it in two forms: a value on each request, or a default set for the workspace. Claude Models on Google Cloud (Anthropic managed) does not let you configure the workspace's inference geo settings, so the default you planned to set is out of reach. Workspace geo, the separate setting for where data is stored at rest, is not configurable there either.

**Comment 2: the model choice is fine.** Through the Messages API, this platform supports data residency on Claude Fable 5.2, 5.1 and 5; Claude Mythos 5.2, 5.1 and 5; Claude Opus 5.6, 5.5, 5, 4.8, 4.7 and 4.6; Claude Sonnet 5.6, 5.5, 5 and 4.6; and Claude Haiku 5.5.

**Comment 3: split out the agent work.** The second commit moves a Claude Managed Agents agent. In Managed Agents, you pin `inference_geo` in the agent's model configuration and can override that pin for one session when the session is created. That capability is listed as available on the Claude API and on Claude Platform on AWS. The Anthropic-managed Google Cloud platform lists only the Messages API for data residency, so the agent should stay on one of the other two platforms if it is to keep its pin.